**New to this. If I just describe what I want in ordinary language, does Workflow Builder for GoHighLevel write the messages too, or only the outline of the automation?**

It writes the messages too. In the Workflow Builder for GoHighLevel plugin, listed in the Claude marketplace, the design-automation skill handles this job. The listing says that it turns a plain description into a complete GoHighLevel workflow with a trigger, waits, conditions and ready message texts. The skill then checks the workflow and, after your approval, saves it as a draft. A draft is not yet live: the listing states that new workflows go live only after a separate yes, and publishing is the job of another skill, publish-automation.